**Searched for a Go package called `anthropicaws` and found nothing. Does it exist?**

Not under that name. It is an import alias, a local name given to a package on the import line. The Anthropic Go SDK's package for Claude Platform on AWS (available in beta) has the path `github.com/anthropics/anthropic-sdk-go/v2/aws`, so it is called `aws`. The package `github.com/aws/aws-sdk-go-v2/aws` is called `aws` too, and importing both would put two packages with one name in your code. Aliasing Anthropic's package removes the collision:

```go
import (
	anthropicaws "github.com/anthropics/anthropic-sdk-go/v2/aws"
	"github.com/aws/aws-sdk-go-v2/aws"
)
```

With that in place, `aws` refers to the AWS SDK package, and you construct the Claude client with `anthropicaws.NewClient(ctx, cfg)`, passing an `anthropicaws.ClientConfig` value.